**When task-tracking tools are missing from an agent session**

An agent running on TypeScript Agent SDK v0.3.268 or later, which bundles Claude Code v2.1.268 or later, may have no tools for tracking tasks, and the model can be the reason. From that version, only Claude Opus 4.7, Claude Sonnet 4.6, Claude Haiku 4.5 and models earlier than those get the tools without extra setup. Any other model, or a model ID unknown to Claude Code, needs an opt-in. The five tools under this rule are `TaskCreate`, `TaskGet`, `TaskUpdate`, `TaskList` and `TodoWrite`.